`answer_box` is the block for writing space after a task in the `lesson.json` content file of the `k12-lesson-plan-creation` skill (anthropics/k12-teacher-skills). With no `height_pt`, it sizes itself to the grade band: K-2 about 200pt, 3-5 about 150pt, 6-8 about 130pt and 9-12 about 115pt. A task answered in a `fill_table` (a grid students write into) or on a `number_line` already has its surface.

```
{type: answer_box, height_pt?, ruled?}
```